Tool search for the Claude API comes in two variants in the Anthropic Go SDK, regex and BM25. Whichever you pick, you have to fill in its type yourself, unlike most Anthropic-defined tools, where an empty literal is enough. The regex variant is `ToolSearchToolRegex20251119Param` and the BM25 variant is `ToolSearchToolBm25_20251119Param`. Each takes the enum value named after it, as shown here.

```go
regex := anthropic.ToolSearchToolRegex20251119Param{
    Type: anthropic.ToolSearchToolRegex20251119TypeToolSearchToolRegex20251119,
}
bm25 := anthropic.ToolSearchToolBm25_20251119Param{
    Type: anthropic.ToolSearchToolBm25_20251119TypeToolSearchToolBm25_20251119,
}
```